**Q: Am I right that JWTs from an Anthropic federation issuer need `iat` as well as `exp`? And how long can they live?**

You're right. Assertions must carry both `iat` (the issued-at claim) and `exp` (the expiry claim), and an assertion with a missing `iat` is rejected.

The lifetime limit is a per-issuer value. In the Anthropic Terraform provider, the `anthropic_federation_issuers` data source exposes it on each item as `max_jwt_lifetime_seconds`, a read-only Number. It is the maximum allowed spread from `iat` to `exp` for that issuer's assertions, and it ranges from 1 to 176400 seconds, which is up to 49 hours.